**What does "Multi Round-Trip" cover in the Model Context Protocol?**

*I'm new to MCP and saw that phrase in connection with version 2026-07-28. Which types belong to it, and who sends what?*

Multi Round-Trip groups three types in the MCP 2026-07-28 schema, all for the case where a server can't finish a request without more input.

- `InputRequiredResult` is sent by the server to indicate that additional input is needed before the request can be completed.
- `InputRequests` is a map of server-initiated requests the client must fulfill, keyed by identifiers the server assigns.
- `InputResponses` is a map of the client's responses to those requests, using the same keys.

An `InputRequiredResult` can hold the `InputRequests` map in its `inputRequests` field, and it MUST include at least one of `inputRequests` or `requestState`.